The iteration limit is one of two exits from the computer use agent loop, the cycle in which Claude requests desktop actions and the application returns results. The other exit is task completion, when Claude responds without requesting any tools. In the Python SDK sample, the limit is the `max_iterations` parameter, defaulting to 10:

```python
def sampling_loop(model, messages, max_iterations=10):
    for _ in range(max_iterations):
        ...
    return messages
```

It exists as a safeguard against infinite loops, which could lead to unexpected API costs.